# Design note: footer signals for background sessions in Claude Code

Claude Code background sessions are full conversations that need no attached terminal, and they continue after agent view, the screen that lists them, has been closed. You can therefore be working in a regular `claude` session while other sessions run, finish or stop to ask something. The footer of the regular session reports on them through a `←` hint, and pressing `←` on an empty prompt opens agent view. Agent view is in research preview, so this interface may change.

The hint has three states.

- For the first ten seconds after the session opens, the footer reads `← for agents`.
- While background sessions wait for your input, the same spot holds their number, for example `← 2 agents`. With more than 99 waiting it reads `← 99+ agents`.
- When sessions finish successfully and none is waiting for input, the footer briefly reports the number finished, for example `← 2 done`.

The waiting count is not continuously live. It updates roughly every ten seconds while the terminal has focus, and it updates at once when focus comes back to the terminal.

A brief color change draws attention to the waiting count. It happens when the number rises, when it falls, and when a background session finishes successfully.

Two options reduce what the footer displays. With `prefersReducedMotion` turned on, you get neither the color change nor the `done` count. Screen reader mode goes further and hides the `←` hint together with its counts.

Once the footer shows that a session is waiting, you can open that session from agent view, reply, and leave it running again.